# Glossary: system messages inside a Claude conversation

These terms apply to `role: "system"` entries in the `messages` array of the Claude Messages API, on supporting models such as Claude Opus 5.6.

**Lasting message.** A system message with `clear_at` unset or set to `"never"`. The model receives its text on every request that includes it. After it is sent it counts as stable history, so from the following turn it can be served from the prompt cache once the cache breakpoint moves beyond it, by hand or through automatic caching.

**Turn-scoped message.** A system message with `clear_at: "next_user_message"`. The feature is in beta and needs the `mid-conversation-system-clear-at-2026-08-21` beta header.

**Render.** To reach the model as text. Token accounting tracks rendering, both in a response's usage and in a token count.

**Cleared.** The state of a turn-scoped message once a user message exists later in the array. It renders nothing and adds zero input tokens, yet it remains part of the history and must be resent verbatim.

**Breakpoint.** A `cache_control` marker on a content block. The blocks of a turn-scoped message cannot hold one, because a cleared message is never part of a cache key and the breakpoint could never match. It belongs on the final block of the user turn just before the message. The top-level automatic caching field passes over turn-scoped messages when it chooses a spot.

**Client-side tool loop.** The application returns `tool_result` blocks in a user message, which clears earlier reminders. Keeping a reminder visible means appending a new copy after each such message.

**Server-side tool loop, paused turn.** Neither a server-side loop nor an assistant turn paused with `pause_turn` adds a user message, so a reminder placed before it still renders on the continuation.